**Our agent's last turn writes a long report, while earlier turns are short. Must I restart the Claude message thread to raise the output limit?**

No restart is needed. `max_tokens` is a free field in the Claude API's message threads beta, so each turn can set its own value. `stop_sequences`, `stream`, `metadata`, and `service_tier` are free as well, and so are other request fields that the message threads rules don't name. Fixed fields such as `model` still have to match. In Python, with `latest` as the previous response:

```python
report = client.beta.messages.create(
    model="claude-opus-5-6",
    max_tokens=4096,  # earlier turns used 1024
    messages=[{"role": "user", "content": "Write the full report."}],
    thread={"type": "continue", "previous_message_id": latest.id},
    betas=["message-threads-2026-08-12"],
)
```